"Unknown failure, no status" is what the log says each time a ferry operator's onboard announcement translator loses its satellite link. The Go program checks for a Claude API error, finds none, and silently drops the announcement. Its developer wonders why these failures carry no HTTP code.

They carry none because they are not API error responses. In the Claude API Go SDK, `*anthropic.Error` represents non-2xx responses. When `errors.As(err, &apierr)` returns false, the problem sits at the transport level, for example a `*url.Error` wrapping a `*net.OpError`. That case belongs in the `else` branch:

```go
_, err := client.Messages.New(ctx, params)
if err != nil {
    var apierr *anthropic.Error
    if errors.As(err, &apierr) {
        // API error response: inspect apierr.StatusCode
    } else {
        // transport-level error (*url.Error wrapping *net.OpError, etc.)
    }
}
```

Network failures count as retryable, so the translator can queue the announcement there and try again.